A freelance consultant has been asked to review a client's automated phone callers using Claude, and she wonders what she needs before she can start and how she proves who she is. The callers are built on Bolna, a voice AI platform for building and running phone-calling agents.

The bolna connector on the Claude marketplace has a stated prerequisite: it requires a Bolna account. Users sign in with that Bolna account via OAuth, which is the sign-in method the listing names. Without a Bolna account, the consultant does not meet the requirement.

The connector works on the user's own Bolna agents, call history, account info and wallet balance, so the account she signs in with matters. Once she has added the connector and signed in via OAuth, Claude can list and inspect agent configurations, review full transcripts, and create or update agents.